**Q: So I've got this little hook script, and I'd really like to see what it does before I wire it into Claude Code and find out the hard way. Can I run it on its own somehow?**

You can, with `test-hook.sh` from the plugin-dev toolkit's hook-development skill (anthropics/claude-plugins-official repository). It tests an individual hook script with sample input before the hook is deployed to Claude Code. The command takes optional flags, then the hook script, then a JSON file holding the test input:

```bash
./test-hook.sh [options] <hook-script> <test-input.json>
```

A plain run with no options looks like this:

```bash
./test-hook.sh my-hook.sh test-input.json
```

If you don't have an input file yet, the same script generates one through its `--create-sample <event-type>` option.